# Counting people in Analytics: three measures

The **Analytics** page of the Claude government organization admin portal describes an organization's people in several ways, and each answers a different question.

**Active users** is a section that reports daily, weekly, and monthly active users. A person is active in a period when Claude answered them at least once during it.

**Members with usage** is a tile on the **Breakdown** tab, which is in beta. Its test is broader: any usage qualifies, so a member who did nothing more than open Claude Desktop is included. The tile counts as many as 10,000 members.

These two numbers need not agree, for three reasons. First, someone who only opened Claude Desktop appears in **Members with usage** but is absent from **Active users**. Second, the periods differ, since **Active users** works with fixed daily, weekly, and monthly periods. Third, **Active users** reports on a single kind of seat tier at a time, either Anthropic-managed or self-managed.

The third measure is a list of names rather than a count. The **Top users** table ranks people by tokens in the selected window and shows up to 100 of them individually, followed by a note on how many were omitted. An owner who wants the complete set can group the **Breakdown** tab by **Member**, which produces a table listing every member with usage.

An organization with 340 members who used Claude, for instance, would see only 100 named in **Top users**, while the member grouping on **Breakdown** would list all 340.